**Evaluating the tax impact of a portfolio move**

When a client's holdings might be moved into a new portfolio, an advisor may want to evaluate the tax impact of that move. Claude can help with the evaluation using tax transition technology supplied through a connector. In Anthropic's Claude for Financial Advisors, that connector comes from J.P. Morgan Asset Management (55ip).